**How to set time limits at three levels of detail with the Anthropic Python SDK**

The `anthropic` package gives every Claude API request 10 minutes unless told otherwise. These steps move from the coarsest adjustment to the most targeted.

**1. One number for the whole client.** Give `timeout` a float, measured in seconds. This client uses a 20-second limit:

```python
import anthropic

client = anthropic.Anthropic(timeout=20.0)
```

**2. Separate limits for reading, writing and connecting.** A single float cannot tell these apart. Build an `anthropic.Timeout` instead:

```python
client = anthropic.Anthropic(
    timeout=anthropic.Timeout(60.0, read=5.0, write=10.0, connect=2.0),
)
```

Take care over where the class comes from. From version 1.0 on, the SDK runs on the `httpx2` library and `anthropic.Timeout` is the same class as `httpx2.Timeout`. An `httpx.Timeout` taken from the `httpx` package will be refused or will break when the request is sent. The same applies to other `httpx` objects, including `httpx.Client`, transports and limits. A module that needs the HTTP library directly should import it this way:

```python
import httpx2 as httpx
```

**3. A limit for one call only.** When a single request should differ from the rest, place `with_options()` in front of it. It accepts a retry count along with the timeout:

```python
client.with_options(timeout=5.0, max_retries=5).messages.create(
    model="claude-opus-5-6",
    max_tokens=1024,
    messages=[{"role": "user", "content": "Hello"}],
)
```

This request runs with a 5-second timeout and `max_retries` of 5. The `client` object is not modified, so the next call made directly on it uses whatever step 1 or step 2 configured.